A recruiting-software company serves all its clients from one Google Cloud project using Claude Models on Google Cloud (Google managed). Its product manager assumes zero data retention (ZDR) is always switched on one client at a time, and is about to approve linking the project to Anthropic.

Linking a project in Anthropic's Verification Portal lets Anthropic match the user profile IDs on requests, which identify each end customer, to the company's user profiles. On this Google-managed offering, the link can have a wider effect: once the company accepts ZDR terms, every end customer in the project can receive ZDR.

The manager should therefore consider all clients in the project before linking it and before accepting those terms. The company can't unlink the project itself. If the project already has access of its own, the Anthropic account team should be consulted before linking.